Sales writing in Anthropic's Small Business plugin comes from `outreach-composer` (prospect outreach, follow-up sequences), `speed-to-lead` (instant replies to inbound inquiries) and `lead-triage` (follow-up drafts). Customers and the public hear from `invoice-chase` (overdue-invoice reminders), `ticket-deflector` (customer service replies), `review-reputation` (public review responses, win-back offers) and `social-content-engine` (post captions and copy). `inbox-manager` handles email replies and drafts, `hiring-screener` candidate responses and rejections, `grant-rfp-writer` cover letters and application prose, and `inventory-planner` vendor emails and PO cover notes. All eleven take the owner's voice from one shared file, `voice-profile.md`.